The 200 response of `GET /v1/compliance/groups/{group_id}`, the Claude API's Get Compliance Group endpoint, is a JSON object describing one group. It has seven fields: `id`, `created_at`, `description`, `name`, `roles`, `source_type` and `updated_at`. Three of them (`created_at`, `roles` and `updated_at`) can be null, and the other four are strings.

```json
{
  "id": "rbac_group_012rppKaSVsmTo6NqRDXQXNF",
  "created_at": "2025-03-12T18:22:41.123456Z",
  "description": "All members of the engineering organization",
  "name": "Engineering Team",
  "roles": [
    "rbac_role_01SGBg3kEnZrdsVR2QmyJbvD",
    "rbac_role_01HtCd4mFoAseWS3RnzKcwE7"
  ],
  "source_type": "scim",
  "updated_at": "2025-03-14T09:05:17.456789Z"
}
```